**Is `resources` optional on a skill entry? My MCP server's skills are single files, so I'd like to skip it.**

It is REQUIRED on every entry, single-file skills included. The Model Context Protocol (MCP) Skills Extension proposal (SEP-2640, Final status, created 2026-04-23) allows two forms. One is an array of `{uri, digest, size}` triples covering `SKILL.md` and every supporting file. The other is the string `"dynamic"`, for dynamically generated content that has no stable digests.

```json
"resources": [
  {
    "uri": "skill://git-workflow/SKILL.md",
    "digest": "sha256:a1b2c3d4...",
    "size": 2314
  }
]
```

The digest above is shortened for display. This array is the unit of content that a host verifies and that a user's approval binds to. An entry that omits `resources`, or gives it any other value, is invalid, and hosts MUST NOT load it.